Keeping controls in one place and making each later rollout decision only once are the benefits a company gets in Claude Enterprise by running a single organization, the boundary that holds its members, groups, settings, and data. Groups then handle separation between teams internally. Three conditions override this choice: units that need their own Anthropic contracts, identity providers that cannot be merged into one sign-in, and a requirement to wall one part of the company off from another's data. If none holds, the company runs one organization.